Owen pasted his whole `managed-settings.json` file into the web console and expected identical behavior. Developers report that commands he had pre-approved now prompt for permission again.

The JSON editor on the Enterprise Admin Console's **Claude Code** page (**Organization settings > Products > Claude Code**) shares the file's format but takes only a fixed list of settings. Claude Code ignores the rest, and a warning under the editor names the ignored settings. That warning is the first thing for Owen to read.

His pre-approvals were allow rules, and allow rules in this JSON don't apply. The default permission mode doesn't apply either. Apart from `hooks` and `statusLine`, no setting in the JSON can run a command or grant a permission. No setting in it can sign in, choose a provider, or choose a model. The page suits restrictions, such as deny rules or a list of blocked models.